**Is server-side fallback a per-request setting on message threads? I'd like to turn it off for cheap turns and edit it on others.**

Editing is allowed, but switching it on or off is not. Server-side fallback works with message threads (beta) on the Claude API, and you commit when you send the create request: either every request of the thread includes `fallbacks`, or none does.

If a continue request omits `fallbacks` on a thread created with it, or introduces it on a thread created without it, the API returns a 400 error with the code `thread_fingerprint_mismatch`. What the field contains is free to differ from one request to the next, so you can change the value on any turn as long as the field stays present.